When did Anthropic personnel actually view the content, and when was that view logged? An Access Transparency event (type `anthropic_access`, on the Compliance API Activity Feed) answers each question with its own RFC 3339 timestamp, next to a unique string `id`. The access may have happened before the activity shows up in the feed. The event normally appears soon after Anthropic records it, with occasional lag. The access time is `accessed_at`, and the recording time is `created_at`.